While Claude Code works through a turn, a rotating word like "Baking", "Architecting", or "Accomplishing" appears in its spinner. Those words come from a built-in list, which Claude Code keeps using as long as nobody configures an alternative. Someone who wants extra words in the rotation, or an entirely different list, sets the `spinnerVerbs` key. User, project, local, and managed settings files all accept it. This configuration shows only two custom words:

```json
{
  "spinnerVerbs": {
    "mode": "replace",
    "verbs": ["Pondering", "Crafting"]
  }
}
```